**My Claude Code self-hosted runners register under their hostnames, which tell me nothing. Can I name them?**

Yes, with Claude Code v2.1.248 or later. Pass `--client-label <label>` or set `SELF_HOSTED_RUNNER_CLIENT_LABEL`, and the runner sends that label when it registers. With neither set, the label is the host's hostname, which is what you're seeing now.

The same value appears in metrics: the runner reports it as the `client_label` label of `claude_code_self_hosted_runner_info`. A runner is the process that executes cloud sessions on your hosts in a self-hosted environment, which is in public beta on Team and Enterprise plans.